**Decision guide: which control restricts apps and folders in Claude Duet for Mac?**

Claude Duet for Mac can work in a member's apps through computer use (in beta, off by default), and it can search and read files in folders the member adds. On Team plans, and on Enterprise plans in the private beta, an Owner or Primary Owner must first turn on the organization's Computer use setting for Claude Desktop. Once it is on, these cases show what each further control does.

**Your organization keeps an App access list.** The list governs Claude Duet as well. Plan around its one exception: when a member shares their screen on a call, the App access list doesn't apply.

**You are thinking of limiting Claude Desktop's folders.** A limit set in Organization settings has a larger effect in Claude Duet than its name suggests. Members don't get a narrower choice of folders in Claude Duet; the folders feature becomes unavailable. Choose this knowing that it removes folders from the Mac app.

**You are thinking of blocking unattended use.** This is the broader of the two organization limits. When an organization blocks unattended use, Claude Duet offers neither computer use nor folders.

**You were planning to write a hook.** Pick another control, because using hooks to restrict computer use or folders isn't supported.

**You already have rules for a tool such as Read.** Those rules don't reach computer use or folders, even though folders involve reading files.

| Control | Effect in Claude Duet for Mac |
|---|---|
| App access list | Applies, except during screen sharing on a call |
| Claude Desktop folder limit | Folders unavailable |
| Unattended use blocked | Computer use and folders unavailable |
| Hooks | Not supported |
| Read or other tool rules | Don't apply |